**Conditional tabs in the MCP Inspector TUI**

Seven tabs of the MCP Inspector's terminal interface (the TUI) are not always visible. Auth, Network, and Console appear only for the transports they apply to. Subscriptions, Skills, Tasks, and Events appear only once a connected server supports them: resource subscriptions, the skills extension, Tasks, and the Events extension, respectively. Events has one more requirement, a modern-era connection (`protocolEra: "modern"` on the server's entry).